Building a financial model can use more of a plan's limits than a typical conversation, and the same goes for other more complex tasks. Anthropic gave that caution on December 10, 2026 about Claude Duet, its standalone proactive agent for work. Within a user's plan, work done with the agent falls under the same limits that apply to Claude and Claude Code.